**When your Anthropic account team is involved in an EFS bucket change**

Your Anthropic account team is the contact for two kinds of customer-owned storage change in Enterprise Frontier Safeguards (EFS, in beta). The first is a move from an Amazon S3 bucket to a Google Cloud Storage bucket, which needs a conversation because Anthropic limits the number of buckets. The second is any bucket change on Claude Platform on AWS, where you ask the team before you change your bucket.